**We want people to type "skip the api package" while a four-minute test run is going. What has to change in the sample Python async tool loop?**

Two things, since Anthropic's sample for the Claude Messages API sends only one user message at the start. First, message building: store the user's text apart from the tool results, and have `add_results`, the function that puts results into `messages`, build every `user` message with the results first and the text after them. Second, waiting: stop as soon as the user sends a message. The loop waits in two places, and both need this. One is a hold, where Claude's `wait` call is left unanswered. The other comes after Claude ends its turn while a call is running.